**Q: How is a run of the law-student plugin's exam-forecast skill supposed to end?**

With a next-steps decision tree, a set of options for what to do after reading the forecast. The skill, in Anthropic's claude-for-legal repository, tells Claude to close with the tree described under `## Outputs` in the plugin's CLAUDE.md configuration file, and to customize the options to what it just produced. Five default branches exist: draft the X, escalate, get more facts, watch and wait, and something else. The skill calls them "a starting point, not a lock-in", so Claude can adapt them to the forecast at hand. The user makes the choice among the options.